# Reference: the phase format in the code-modernization plugin's brief

The modernize-brief command of the code-modernization plugin (`anthropics/claude-plugins-official`) writes a Modernization Brief whose Phased Sequence holds 3–6 phases. Each phase takes one exact shape, because the build commands and the progress pane read it:

```
#### Phase N — <name>
Command: /code-modernization:modernize-transform | -uplift | -reimagine      (exactly one)
Modules: <module ids exactly as in topology.json, comma separated>
Scale: S | M | L | XL
Risk: <level>; <top 2 risks and mitigations>
Entry criteria:
- [ ] <a condition that can be checked>
Exit criteria:
- [ ] <a condition that can be checked>
```

**Scale.** The T-shirt size is anchored to the phase's share of the assessment's complexity index. It ranks phases against each other and is not a duration. No person-months, weeks, dates or delivery estimate appear in the brief, on the grounds that agentic work does not follow human-team productivity.

**Criteria.** These are conditions, never states. "All P0 rules in Phase 1 proven equivalent" is a criterion, whereas "P0 rules proven" is a claim. Checkable entry preconditions include "baseline recorded in `analysis/$system/BASELINE.md`" and "pilot playbook approved". Build commands are bound by the criteria: ticking a box or adding a note is allowed, rewording is not, and a suggested change goes on a `Proposed revision:` line. The approver changes execution by editing the file, since chat messages are not honored.

**Order and drawing.** A cross-stack rewrite is ordered by strangler fig, with the lowest risk and fewest dependencies first. An uplift, a same-stack version bump, goes build-graph leaf-first, libraries ahead of the apps using them. The phases are drawn as a Mermaid `flowchart LR` of sequence and dependencies. A `gantt` is never used, because it encodes durations the plan deliberately does not claim.